A platform engineer at a game studio is automating setup for an agent that moderates player reports through an MCP server. His provisioning job holds an Admin API key, and he assumes it is the right key for creating the vault and credential.

It isn't. For workload authorization grants (WAG), the Claude Managed Agents beta feature (available by request) that lets an agent call an MCP server as itself, Admin API keys aren't supported. The job should authenticate in one of three ways: CLI sign-in, Workload Identity Federation, or a Developer API key.

He also needs permission to create vaults and `wag` credentials in the workspace where the agents run. In the Default Workspace, the `developer` organization role carries it. If the moderation agent runs in any other workspace, the permission comes from the Workspace Developer role.